**Resolution versus deflection: the design idea behind Intercom's Fin**

Intercom is a customer service software company based in Europe, with more than 25,000 customers. Its AI agent, Fin, runs on Claude through the Claude Platform. Fin answers support queries 24/7 in a personalized, conversational way, which leaves human agents free for the more complex queries.

The economic problem that Fin addresses was described in Anthropic's case study of Intercom by Fergal Reid, Intercom's VP of AI. "Customer support is very expensive to deliver," he said. In his account, support reps lose a lot of time hunting for authoritative answers, even when the question is one they have met before. Businesses are then left with three poor options: respond more slowly, accept lower quality, or hire at a rate that cannot be sustained.

One way to automate support is deflection, in which an AI agent focuses on deflecting customer inquiries. Intercom rejected that goal in favor of resolution, meaning that the customer's question actually gets answered. Reid put it this way: "We never wanted to build a deflection engine that would just frustrate a customer and get in their way. We've always believed that truly resolving customer questions is the better approach to customer support in the long run."

The headline figures in Anthropic's case study are resolution rates. It reports that Fin achieved a 51% average resolution rate out of the box, before any customization or tuning, and that it resolved up to 86% of a customer's support volume with human-quality, personalized responses.